**Worked example: submitting a Message Batch and reading its results in Python**

Suppose that two prompts should go to Claude Opus 5.6 (`claude-opus-5-6`) as one Message Batch, which is an array of Messages API requests. The Anthropic Python SDK exposes this feature through `client.messages.batches`.

Submission comes first. Each request gets a `custom_id` that identifies it, and its `params` repeat what a standard Messages API call would take, here `model`, `max_tokens` and `messages`.

```python
import anthropic

client = anthropic.Anthropic()

client.messages.batches.create(
    requests=[
        {
            "custom_id": "my-first-request",
            "params": {
                "model": "claude-opus-5-6",
                "max_tokens": 1024,
                "messages": [{"role": "user", "content": "Hello, world"}],
            },
        },
        {
            "custom_id": "my-second-request",
            "params": {
                "model": "claude-opus-5-6",
                "max_tokens": 1024,
                "messages": [{"role": "user", "content": "Hi again, friend"}],
            },
        },
    ]
)
```

Results become accessible once the batch has been processed, and the signal for that is `.processing_status == 'ended'`. At that point, pass the batch's ID (the placeholder `batch_abc123` below) to `results()` and walk through the entries.

```python
batch_id = "batch_abc123"
result_stream = client.messages.batches.results(batch_id)
for entry in result_stream:
    if entry.result.type == "succeeded":
        print(entry.result.message.content)
```

The check on `entry.result.type` comes before the read, so `entry.result.message.content` is printed only for entries that succeeded.

A failure of the call itself is reported by exception. If the SDK cannot connect, or the API answers with a 4xx or 5xx error response, the SDK raises a subclass of `anthropic.APIError`. Logging code should also note that `entry.result.message` is a nested object, and reading `_request_id` (the request's identifier) on a nested object raises `AttributeError`; that property is read on the top-level object.